**An installed mod stopped being a start-up blocker in Claude Code 2.1.327**

Having a mod installed that hooks tool calls ceased to prevent one Claude Code feature from starting as of the November 17, 2026 release, version 2.1.327. An administrator who wants that feature to stay off can still arrange this through managed settings. The feature in question is Code Mode.